**Q: I want a Claude Managed Agents agent to produce a summary every morning. Do I need my own cron job to kick off sessions?**

Scheduled deployments do this for you. In Claude Managed Agents (beta), a scheduled deployment runs an agent on a recurring cron schedule.

The feature comes with deployment runs, along with pause and auto-pause behavior. Deployment budgets are available too, for capping spend. In the SDK, the relevant calls sit under `client.beta.deployments.*` and `client.beta.deployment_runs.*`, and the SDK sets the `managed-agents-2026-04-01` beta header on both automatically. Create the agent first, as with any Managed Agents work, and then set up the deployment with your morning schedule.